**Case study: a Salesforce credential in Claude Tag whose token went nowhere**

This hypothetical case follows an administrator at a Claude Enterprise organization, the only kind that can use the beta Claude Tag API.

**Setup.** The administrator added an `oauth2_jwt_bearer` credential to a Bundle. With this type, Claude Tag creates a JSON Web Token (JWT) signed with RS256, swaps it for an access token following RFC 7523, and attaches the result to Claude's request as the `Authorization` header. In `allowed_hosts`, the list of hosts that get the credential, the administrator entered only the host of the token endpoint.

**Symptom.** The credential was stored, yet none of Claude's requests carried the token.

**Cause.** The listed host was unnecessary and the needed one was missing. Claude never calls the token endpoint; Claude Tag does, so that host can stay out of the list. Salesforce's token response, however, contains an `instance_url`. When that field is present, the access token is restricted to the host in that URL, and if `allowed_hosts` lacks it, no request receives the token.

**First fix attempt.** The administrator sent an update containing only a new `allowed_hosts` list with the instance host. It returned `400` with `credential_auth_required`. Replacing a host lets the credential match requests that it didn't match earlier, and such an update must carry the secret. The same holds for changing an `auth` setting.

**Second attempt.** The update included `auth` with `type` and `private_key`, the secret for this type. The key sent replaced the stored key.

**Follow-up.** The administrator also stopped treating `scope` as a guarantee. Claude Tag sends it only as a claim in the JWT, and a service that ignores the claim can grant more access than requested, or less.